**Claude won't switch my Cowork thread to Claude Haiku 4.5**

*I asked in a thread to move to Claude Haiku 4.5 and it didn't happen. Is that model blocked for projects?*

It isn't blocked; Claude just won't make that pick for you. Where an organization deploys Claude Desktop with its own model provider and has turned on the project coordinator, you can ask Claude to change models in the project's chat or in one thread. Claude doesn't choose a model that Claude Desktop knows can't run Auto mode, and Claude Haiku 4.5 is one. While that chat or thread is in Auto mode, Claude also skips models that Claude Desktop can't recognize.

You can pick any model yourself, in the thread or in the project's settings.